`ortex-short-analysis` is a skill in the ORTEX plugin for Claude. It is a methodology for reading short interest, short-squeeze risk, cost-to-borrow and securities-lending signals using ORTEX data. One occasion it is meant for is a user asking how heavily a stock is shorted. According to the plugin's Claude marketplace listing, the bundled analyst skill shows Claude how to read short-selling signals together.